**An environment variable that older gateway sessions needed**

On Claude Code versions earlier than v2.1.207, a session behind the Claude apps gateway needed `CLAUDE_CODE_ENABLE_AUTO_MODE=1` set, and administrators could push it out in the `env` block of the managed policy. The feature it enabled is auto mode. Gateway sessions support it, subject to two conditions: the model must be a supported one, and certain models call for a specific Claude Code version on the developer's machine. Whatever the upstream provider needs for auto mode's server-side action checks is passed along by the gateway.